Mei, an account manager, exports a spreadsheet from her CRM, uploads it to Claude, gets an account assessment, and then retypes the result into the CRM. She wants fewer round trips.

Connectors in a Claude plugin address this. A plugin is a group of files that teaches Claude a specific job, and connectors are the components that link Claude to her tools. With a tool connected, Claude can pull what it needs mid-workflow and write results back. Mei can direct Claude to search broadly across a connected tool or to look in one specific place, depending on what the workflow needs.

Connectors are optional. If one of her data sources isn't connected, the plugin still works: she uploads the data manually or describes the situation. Plugins are available on all paid plans (Pro, Max, Ultra, Team, Enterprise).